**Reference: tools named in the Inkbox listing**

Inkbox is a Claude marketplace plugin that connects an AI assistant to its own communication channels. Its listing names the tools below, arranged here by subject. One rule applies to all of them: the user picks a single identity when connecting, everything runs against it, and each action is scoped to that identity's own data.

**Calls and channel status.** Three tools concern calls, and a fourth concerns the status of a channel.

```
inkbox_call_get
inkbox_call_transcript_list
inkbox_calls_list
inkbox_channel_status_get
```

**Contacts.** Tools named for a single contact cover creating, deleting, getting, looking up and updating. Two are named for listing, one for contact rules and one for contacts. The last pair exports and imports contacts as vCards.

```
inkbox_contact_create
inkbox_contact_delete
inkbox_contact_get
inkbox_contact_lookup
inkbox_contact_update
inkbox_contact_rules_list
inkbox_contacts_list
inkbox_contacts_vcard_export
inkbox_contacts_vcard_import
```

**Email.** Four tools are named for outgoing mail: send, reply, reply all and forward. Three more are named for getting an email, deleting it and updating its flags. Threads have a get tool and a delete tool, while attachments have a get tool and an upload tool.

```
inkbox_email_send
inkbox_email_reply
inkbox_email_reply_all
inkbox_email_forward
inkbox_email_get
inkbox_email_delete
inkbox_email_flags_update
inkbox_email_thread_get
inkbox_email_thread_delete
inkbox_email_attachment_get
inkbox_email_attachment_upload
```

Spelling matters when these names are recalled. The singular forms `inkbox_call_` and `inkbox_contact_` begin most call and contact tools, whereas `inkbox_calls_list`, `inkbox_contacts_list` and the two vCard tools use the plural.